**I assumed summarize-and-keep-the-tail was limited to the latest Opus. How many models really have it if I call the Claude API directly?**

Eighteen, which is more than any other platform lists. Keep-tail compaction, where older turns become a summary block and recent turns follow it word for word, is in beta on the Claude API's Messages API for:

- **Fable:** Claude Fable 5.2, 5.1 and 5
- **Mythos:** Claude Mythos 5.2, 5.1, 5 and Claude Mythos Preview
- **Opus:** Claude Opus 5.6, 5.5, 5, 4.8, 4.7 and 4.6
- **Sonnet:** Claude Sonnet 5.6, 5.5, 5 and 4.6
- **Haiku:** Claude Haiku 5.5

All of them require the beta header `compact-2026-09-04`. Cloud platforms carry shorter lists, so check yours before assuming the same coverage.